Score-both-orders is a remedy for position bias, the influence that placement has on an LLM judge (a model used as grader) in pairwise comparison. The judge sees each pair in both arrangements, and the results are averaged. A Claude Platform eval can use the alternative remedy instead, which is to randomise which response is A and which is B, separately for every case.